Applications for Enterprise Frontier Safeguards (EFS, in beta) in Anthropic's Verification Portal are made per company. The one to submit from is the organization where EFS or the data retention exemption for Covered Models (models that require data retention) will be used. A second application should not follow an earlier one. Government agencies are treated individually, each applying on its own. The rule spans Claude Platform, Claude Platform on AWS, and Claude Models on Google Cloud (Anthropic managed).